A piano-practice planner's first draft of token renewal keeps only the new access token from a successful response and leaves the studio's old refresh token in storage.

With Linked billing (Claude Platform OAuth, in beta), each refresh replaces the refresh token that was sent, so both new tokens must be stored. Anthropic's Python refresh sample does this after a `200`, and derives both expiries in Unix seconds from a timestamp taken just before the request went out:

```python
issued_at = int(time.time())  # before the request is sent
...
body = response.json()
tokens = ConnectionTokens(
    refresh_token=body["refresh_token"],
    access_token=body["access_token"],
    expires_at=issued_at + body["expires_in"],
    refresh_expires_at=issued_at + body["refresh_token_expires_in"],
)
```

Anyone who holds an access token can bill that customer until it expires. The sample's dataclass declares both token fields with `field(repr=False)`, so printing a `ConnectionTokens` object doesn't reveal them:

```python
refresh_token: str = field(repr=False)
access_token: str = field(repr=False)
```